**`$.ui.notify(text)` in the Claude Code mods API**

`$.ui.notify(text)` sends a notification from the user's terminal, outside Claude Code itself. Delivery follows the user's `preferredNotifChannel` setting. The title defaults to the mod's name, and a non-empty `{ title }` replaces it exactly as given. A mod has no say over the channel, and Claude Code puts no cap on how frequently a mod notifies, which leaves that user setting as the sole switch.

```javascript
$.ui.notify('Turn finished')
```